Copying contacts out of a desktop address book produces entries like `Dana Ruiz <dana@example.com>`. A developer at a film post-production house pasted two of them into the list of people who should be warned about the subtitle-review agents.

Those entries need trimming before a self-hosted Claude Managed Agents server can use them. The part in front of the angle brackets is a display name, and no address in `mail.recipients` may carry one. The sender follows the same rule: `mail.from` is a bare address. The settings file should read:

```yaml
mail:
  host: smtp.example.com
  from: cma-server@example.com
  recipients:
    - dana@example.com
    - omar@example.com
```

Both people then receive every risk detection alert, the emails sent when a daily check finds new high-risk sessions or when an agent is paused. The developer restarts the server to apply the edit.